**How to get Claude API traces from Claude Models on Google Cloud (Anthropic managed)**

Since December 15, 2026, API tracing works on Claude Models on Google Cloud (Anthropic managed). You register an OpenTelemetry destination, and the API exports spans, the trace records of your requests, to it.

1. **Confirm your role.** Adding a destination on this platform takes the `roles/claude.admin` role.
2. **Add the destination.** You can do it in the Claude Console or with the Admin API. Once it exists, the API exports spans for your requests there.
3. **Review older automation.** OpenTelemetry export came out of beta on December 16, 2026. The telemetry destinations API does not require the `telemetry-destinations-2026-08-11` beta header anymore, so a script that manages destinations can be migrated off it.
4. **Consider the client side.** If your service is written in Rust, the Anthropic Rust SDK has OpenTelemetry tracing among its features and works with Claude Models on Google Cloud in both forms, Anthropic managed and Google managed. The SDK is in public beta and installs from crates.io:

```bash
cargo add anthropic
```

One related change affects anyone who reviews destination changes through the Compliance API Activity Feed. The activities `platform_telemetry_destination_created` and `platform_telemetry_destination_updated` now keep just the scheme, the host, and any port of each destination URL. An entry therefore reads like `https://collector.example.com`. Entries recorded before the December 16, 2026 change still hold the whole URL.